Finding out when a workspace was enabled for a federation rule, and who enabled it, takes two read-only attributes in the Anthropic Terraform provider (public beta). The time is in `created_at`. The actor, if known, is identified by a tagged ID beginning with `user_` or `svac_`, stored in `created_by_actor_id`. Both are String attributes of the `anthropic_federation_rule_workspace` resource.